**Q: Two quick ones for Claude Code: how do I see what's loaded into the session right now, and how do I tell which model I'm on?**

Each has its own slash command. Run `/context` to inspect what is currently loaded into context, the text the model is working with.

Run `/model` to see which model you're using, check which ones are available to your account, and switch between them. Your default depends on how you signed in and on your organization's settings. Since exact model names, versions and availability change over time, `/model` is always the authoritative list for your account. Changing models mid-session keeps your Claude Code conversation intact.